**Our Linked billing app jumped from Testing straight to Active in the Claude Console. It never showed In review. Did something break?**

Nothing broke if Anthropic invoices your organization for its API usage. Anthropic doesn't review Linked billing apps from organizations with invoiced billing, meaning those that are invoiced and don't buy prepaid credits. Such an app is live as soon as you publish it, so there is no **In review** period to wait through.

**Active** means that any eligible customer can now link their organization to the app, and linking is no longer limited to your test users. Linked billing is part of Claude Platform OAuth, a Beta Service, so its endpoints, parameters and behavior can change during the beta.